**Q: The Claude Code iMessage plugin wants an ID for my group chat and I've clicked all over Messages without finding one. Where is it?**

Messages.app doesn't expose it, which is why you can't find it there. The identifier is the chat GUID, which has the form `iMessage;+;chat…`, for example `iMessage;+;chat123456789012345678`. The plugin gives you two places to get it. The first is the `chat_id` field in the output of the `chat_messages` tool. The second is the server's stderr log, where it appears when the server drops a group message. Once you have the GUID, pass it in quotes to `/imessage:access group add`.